**Am I right that ip-clause-review is supposed to confirm it used my practice profile and looked at assignment language before handing over the memo?**

Yes, both items are on the quality checklist that the ip-clause-review skill (claude-for-legal ip-legal plugin) runs before delivering. The first item is that the practice profile, the CLAUDE.md file written by the plugin's cold-start interview, was loaded and that the memo's jurisdiction note reflects what the profile contains. The second is that the assignment gap was checked first. That second item applies to employment, consulting, SOW (statement of work), and work-for-hire agreements. The practice profile is stored at `~/.claude/plugins/config/claude-for-legal/ip-legal/CLAUDE.md`.